With a bucket, an encryption key, and roles ready in her cloud account, the developer of a restaurant menu-writing tool on Claude Platform has one gap left. Her workspace doesn't know about the bucket yet, and she isn't sure whether linking it is done by hand or in code.

Either works for customer-owned storage, the part of Enterprise Frontier Safeguards (EFS, in beta) that keeps workspace data in your own bucket. On Claude Platform, the standard path is to create the bucket, its key, and its roles, then connect them in the Claude Console. This applies to Amazon S3 and to Google Cloud Storage, where you also create grants to Anthropic's accounts.

The alternative is the Admin API, with which you register, activate, and attach the bucket. That route doesn't remove the Console entirely: you still get the setup file from the Claude Console.